After an update, Priya noticed that her long Claude Code sessions were being compacted where they used to keep growing. She runs a research lab's tooling and points Claude Code at a model ID that it doesn't recognize.

The cause is a change in Claude Code 2.1.223. Auto-compact, the feature that compacts a conversation automatically, now keeps sessions on unrecognized model IDs within the assumed context window. Before that release, such sessions were allowed to grow past the window that Claude Code assumed for them.

If Priya wants the previous behavior back, she sets this environment variable:

```
CLAUDE_CODE_DISABLE_UNKNOWN_MODEL_WINDOW_ENFORCEMENT=1
```

With it set, a session on an unrecognized model ID can again grow beyond the assumed context window.